**No command is exempt from path validation**

A request like the one below begins with the expected prefix, yet its `../` segments lead outside the memory directory:

```json
{
  "command": "delete",
  "path": "/memories/../../secrets.env"
}
```

An application that ran it unchecked would act on a file outside `/memories`. Preventing this requires validating every path, whichever command carries it. The requirement is path traversal protection, and it is mandatory for any implementation of the Claude API's memory tool, the client-side tool through which Claude keeps files across conversations.